"Use `analyze_form.py` for the fields" is all that a developer wrote in the instructions for a summer camp's enrollment assistant. A teammate points out that the sentence could mean either executing the file or studying its code. The instructions belong to an Agent Skill, a `SKILL.md` file bundled with scripts and other resources, and a Skill should state which of the two actions Claude is meant to take.

- To have Claude run the script, which is the most common case: "Run `analyze_form.py` to extract fields".
- To have Claude read it as reference, which suits complex logic: "See `analyze_form.py` for the field extraction algorithm".

Execution is preferred for most utility scripts because it is more reliable and efficient. The enrollment assistant only needs the list of fields from each PDF, so the developer switches to the "Run" wording.